**Q: My design routes every approval through `AskUserQuestion`, since the tool is always there. Any hole in that plan?**

The hole is the word "always". `AskUserQuestion`, the tool that puts decisions to a user as questions with concrete options, may be unavailable, and headless runs are one such case. A workflow that depends on it for decisions needs a second path.

The claude-api skill's `latency-optimize` workflow shows one. Without the tool, the agent asks one short question at a time. If the user said not to wait, the agent states its assumption and carries on. That fallback doesn't loosen the approval rules: nothing billed runs without a yes or a budget the user named, and committing needs a yes of its own.